**Reference card: the Daloopa connector and its three tools**

*What it is.* Daloopa appears among the listings of the Claude marketplace on claude.com as a connector, meaning an add-on that links Claude to an external service. Adding it to Claude brings in financial fundamental data and KPIs (key performance indicators), delivered with hyperlinks. The listing page offers an "Add to Claude" button.

*Tools.* A tool is a named function that a connector makes available to Claude. The Daloopa connector has three of them, spelled as follows:

```
discover_companies
discover_company_series
get_company_fundamentals
```

Two of the names begin with `discover_` and one begins with `get_`. The first uses the plural "companies," while the other two use the singular "company." The marketplace entry gives the names only, without parameters or descriptions of the individual tools.

*Where the data originates.* According to the listing, Daloopa's fundamental data is of high quality and comes from three kinds of material:

1. SEC filings, the documents that companies file with the U.S. Securities and Exchange Commission.
2. Investor presentations.
3. Any public financial documents, a category that the listing leaves open-ended.

*How figures are linked.* The listing states that a hyperlink to the originating document overlays each data point, so every figure is described as carrying its own pointer back to the filing, presentation or other public document behind it.